# Decision guide: who should be able to invoke a Claude Code skill?

A Claude Code skill is a `SKILL.md` file of instructions, with frontmatter fields at the top that configure it. With no restriction set, a skill has two possible invokers. You can type `/skill-name`, and Claude can load the skill automatically when it is relevant to the conversation. Two frontmatter fields narrow this.

**Does the skill have side effects, or do you want to control its timing?** Set `disable-model-invocation: true`. You can still invoke the skill, but Claude can't start it on its own. `/commit`, `/deploy` and `/send-slack-message` are typical cases, because a deployment shouldn't begin merely because the code looks ready to Claude.

**Is the skill background knowledge and not an action?** Set `user-invocable: false`, which leaves Claude as the only invoker. A `legacy-system-context` skill that explains how an old system works fits here. Claude should have that knowledge when it matters, but typing `/legacy-system-context` is not a meaningful action for a person.

**Neither?** Leave both fields out.

The choice also decides whether the skill's description sits in Claude's context:

| Frontmatter | You can invoke | Claude can invoke | Description in context |
| :- | :- | :- | :- |
| (default) | Yes | Yes | Yes |
| `disable-model-invocation: true` | Yes | Not on its own | No |
| `user-invocable: false` | No | Yes | Yes |

Under all three settings, the full skill content loads when the skill is invoked.